**If Claude searches the web in our Office add-ins, will the results land in our collector?**

No. In the telemetry that Claude for M365 (the add-ins for Excel, PowerPoint, Word, and Outlook) sends to your custom OpenTelemetry collector, a web search's tool output holds two things: the number of results, and the API's error code or `ok`. A web fetch's output holds that same code, the host of the address, and the length of the page's data in characters. For a PDF, that length is measured on its base64 text. Search results and page text appear in neither output. The tool inputs are a different matter: they include the search words and the fetched address when the call has a tool span.